Workspace Admin is the one workspace role that an organization billing member on Claude Platform can be upgraded to while keeping the billing role. Apart from that upgrade, the workspace roles of organization admins and billing members cannot be changed as long as they hold those organization roles, and these members cannot be removed from workspaces either. Any other adjustment to their workspace access starts with changing their organization role.